Raising the retry count is the first thing a developer tries when a pet-adoption site's profile writer starts getting 429s from the Claude API. With `max_retries` turned up on the Python SDK client, every attempt still fails, and the responses carry no hint about how long to wait.

That pattern fits the monthly spend cap of the organization's usage tier. It shares the status 429 and the type `rate_limit_error` with an ordinary rate limit, but it behaves differently: the response has no `retry-after` header, and requests keep failing until access resumes. More attempts or longer backoff will not clear it.

In code, the way to separate the spend-cap 429 from a rate-limit 429 is to check the error code. When it indicates the spend cap, the profile writer can pause its queue and notify a person instead of looping on retries.